**Text blocks and tool use blocks in one Claude message**

A text block and a tool use block can appear together in a single assistant message when Claude uses tools. The text block explains what Claude is doing, and the tool use block requests a tool call. The conversation history in the Python reminder example of the Claude Academy course on Claude with Google Cloud's Vertex AI shows this: one assistant message held an explanation of the process along with a request for the `add_duration_to_datetime` tool.